**Beta names across Claude platforms**

A beta name, the string that identifies an experimental Claude feature, is spelled identically on every platform that accepts it. Acceptance is not universal, though: a platform may not accept every beta. Four platforms take the name in the `anthropic-beta` header, matching the Claude API:

- Claude Platform on AWS
- Claude Models on Google Cloud (Anthropic managed)
- Claude Models on Google Cloud (Google managed)
- Claude in Microsoft Foundry